**Q: After a fallback, can I hardcode the assumption that the same model keeps answering? And where do I see it when streaming?**

Don't hardcode it. Sticky routing, which in the Claude API's server-side fallback beta sends later requests that set `fallbacks` directly to the fallback model that answered, is best effort. The requested model may run again on any turn, so your code must cope with a response from either one. Read the top-level `model` field, which names the model that produced the message.

On a stream, the routing decision is made before the stream opens. A turn served by sticky routing therefore names the fallback model in `message_start`, and no `fallback` block appears.